**Will Claude be told before its tool results get cleared?**

*I'm moving an agent to Claude Opus 5.6. My design counts on the model getting a heads-up so it can jot down notes before old results disappear.*

Don't count on that. Claude Opus 5.6 and Claude Sonnet 5.6 get no warning before context editing clears tool results. Context editing is the Claude API beta (`context-management-2025-06-27`) that removes stale content from a transcript without leaving a summary. You have two ways to handle this on those models. One is to test that the model saves what it needs to memory in time, before the clearing happens. The other is to list the tool in `exclude_tools`, which keeps that tool's results out of the clearing.